Claude Duet, Anthropic's app in which Claude works as a proactive agent for busy professionals, left research preview and became available in more than 150 countries. Access covers the Pro, Max, Ultra, and Team plans, and there is no waitlist. In the same product update, Anthropic said it was working to bring Claude Duet to the EEA (European Economic Area), the UK, and Switzerland next.